`enabled`, when omitted from or removed from the `settings` of an `anthropic_beta_claude_tag_slack_workspace` resource in the Anthropic Terraform provider, does not stay as it was. Terraform clears the stored value, and the Slack workspace then inherits the setting. Because Claude is on when nothing sets `enabled`, clearing a stored `false` can turn Claude on. The configuration below leaves `enabled` out, so applying it clears any stored value:

```terraform
settings = {
  instructions = "Keep replies short."
}
```

Setting `enabled = false` is what keeps Claude off.